"Move any added hosts" is the step that brings added Docker Compose hosts onto the new install in a Claude Enterprise MCP tunnel certificate option change. Those hosts still use the first install's certificate authority (CA) after the second install is up. Once the second install passes the tool call test, remove each host and add it again from the second install, the new first host. Use each host's own name and directory, and finish before you remove the first install.